**Q: I ran the `platformSettings` query against TRES and some of our chains are missing. Is that because it only lists platforms where someone has overridden something?**

Yes, that is how it works. The top-level `platformSettings` query in the TRES MCP GraphQL API returns only platforms or accounts with explicit overrides, so a platform running on all defaults doesn't appear. Each entry under `results` carries `settingsId`, `platform`, `internalAccountId` and a nested `platformSettings` object:

```graphql
query {
  platformSettings(platform: ETHEREUM) {
    results {
      settingsId
      platform
      internalAccountId
      platformSettings {
        commitStrategy
        calculateBalanceDiff
        minLastSyncedAt
        maxToDate
      }
    }
  }
}
```

Those four nested fields are only a sample. The tres-settings-management skill in the TRES Finance plugin points to `introspect("PlatformSettingsObjectType")` for the full list.